**My GitHub workflow can fetch its OIDC token now. Where do I tell Anthropic to trust it, and is clicking through a UI the only way?**

In the Claude Console, Workload Identity Federation is configured on the Workload identity page at `platform.claude.com/keys/workload-identity`. Click **Connect workload**, then choose the **GitHub Actions** tile. A wizard guides you through three resources and creates them for you: it registers the issuer (GitHub's token issuer), creates a service account, and creates a federation rule, which determines the workflow runs that can authenticate to the Claude API.

The UI is optional for the issuer and rule values, because you can send them to the Admin API instead. The values are identical on both paths. The issuer URL, for example, is `https://token.actions.githubusercontent.com` whether you type it into the wizard or submit it through the Admin API.